**We run one codebase against the Claude API, Bedrock and Google Cloud. Is the "same betas on both requests" rule for fallback credit identical everywhere?**

Not quite. A fallback credit (beta) retry normally repeats the refused request's betas, but two exemptions depend on the platform:

- `fast-mode-2026-02-01` doesn't have to match on the Claude API. On Claude Models on Google Cloud (Google managed), the retry must leave it out.
- `thinking-binding-controls-2026-08-01` is exempt, except on Claude Models on Google Cloud (Google managed) and Amazon Bedrock, where it has to match.

Check your shared header list for `context-1m-2025-08-07` too. On models whose context window is 1M tokens it has no effect, so omit it from the original request and from the retry.